Dimmed text where a Claude Code mod was supposed to show a picture can mean the terminal isn't one that draws pictures. That text is the `alt` prop of the mod's `Image` element, the element for PNGs and raw pixels. The terminals that render it as a picture are Ghostty, kitty from version 0.28, and iTerm2 from version 3.5, the last only with Claude Code v2.1.305 or later. Everywhere else the dimmed `alt` text stands in for the `Image`.